Users of a Claude Code plugin slash command can be shown which arguments the command takes. In the example command of example-plugin (anthropics/claude-plugins-official), a required argument appears in angle brackets as `<required-arg>` and an optional argument follows in square brackets as `[optional-arg]`. The plugin author places this text in the command file's frontmatter, its opening settings block, under the field called `argument-hint`:

```yaml
argument-hint: <required-arg> [optional-arg]
```